The **Add to workspace** flow in the Claude Console is how organization users and organization developers gain entry to a Claude Platform workspace, and an admin has to add them. It begins on the Members page, `platform.claude.com/settings/members`, with a click on **Add to workspace**. You then select three things: the workspace, the organization member, and the workspace role that the member will hold there. Clicking **Add to workspace** a second time confirms the change.